**Two checks before automating Claude's Slack settings**

Before an admin team writes a script that sets a default model or standing guidance for Slack channels, it should confirm two things. First, the organization must be a Claude Enterprise organization, because no other kind has access. Second, the team should plan for a beta feature whose beta header is `experimental-claude-tag-2026-10-21`. The interface that these conditions describe is the Claude Tag API.